Once a request for more budget is granted, Sofia's cost dashboard at a retail chain has to show the new cap: how much, in what currency, for whom, and over what window. She is designing the table columns.

Her columns map onto the `spend_limit` object in the response of the Claude API's beta Approve Spend Limit Increase Request endpoint. A spend limit is a cap on metered spend for one scope and period. The object has `"type": "spend_limit"` and the fields `id`, `amount`, `auto_raise`, `currency`, `is_enabled`, `period`, `scope`, `created_at` and `updated_at`. `scope` says what the limit applies to, and a per-user scope looks like this:

```json
{"type": "user", "user_id": "user_01WxYzAbCdEfGhJkMnPqRsTu"}
```

`amount` is a string in the minor unit of `currency`, so `"50000"` in USD is $500.00, and it is `null` when no numeric cap is configured at that scope. Her parser also allows for `spend_limit` itself being `null`.